At a logistics company, staff engineer Lena has three ideas for spreading Claude Code: a hack day, a regular drop-in session, and capturing things her team keeps repeating. The Champion Kit plugin for Claude Code groups a command for each under "Run a play".

`/champion-kit:hackathon` plans a hack day from her real backlog, or as open-ended creative play with starter ideas.

`/champion-kit:office-hours` sets up the drop-in session. It builds the agenda and writes up the answers, and it puts the office hours on her calendar only if her connector allows it and she approves.

`/champion-kit:patterns` finds repeats worth turning into rules or skills, along with good practices worth spreading.

Lena can type any of them with nothing after it and answer the questions it asks.